**Every prompt in Claude Code fails with this. Fix?**

```text
Not signed in to the Cloud gateway — run /login.
```

Run `/login` and complete the sign-in on the **Cloud gateway** screen. The message means your administrator's managed settings require the Claude apps gateway sign-in on this machine, and the session doesn't have one, so model requests fail. One cause is that the policy reached the machine and you haven't run `/login` since then.

There is one version-specific exception. Claude Code v2.1.265 had a regression that showed this message in some LLM-gateway and proxy setups with no administrator requirement at all, and updating to v2.1.266 or later resolves that case.